The dashboard for a supplier audit product shows activity from an agent that reviews hundreds of vendor reports in the background. Its developer wants a separate panel for these big jobs and has been guessing at which activity belongs there by scanning the agent's text for keywords.

Claude Managed Agents offers something more direct. Dynamic workflows let an agent run many agents in phases as a background workflow run, and those runs have their own family of events, named `workflow_run.*`. The asterisk stands for the rest of each event's name.

In Managed Agents, a session sends events back to the application, and the primary way to receive agent output in real time is this endpoint:

```
GET /v1/sessions/{id}/events/stream
```

For the panel, the developer drops the keyword scan and handles events whose names begin with `workflow_run.`.